**Q: I'm new to Claude Tag. If I ask it in a Slack channel to check my calendar, I'm guessing it just goes ahead and does that without telling me?**

No, it checks with you first. In the beta feature that Anthropic announced on September 24, 2026, Claude Tag can use your own connectors, meaning links to tools such as your calendar, drive, or CRM accounts. When one of your requests in a Slack channel needs one of those connectors, Claude asks you the first time, and then uses the connector in the thread. A calendar request would therefore begin with that question if it is the first time the connector is needed.